**For live captions in the Zoom Video SDK for Linux, do I compare the permission check to `ZoomVideoSDKErrors_Success` the way I do for cloud recording?**

No, this check returns a plain boolean. In the Zoom plugin's singleton-hierarchy guide (anthropics/knowledge-work-plugins), real-time speech-to-text comes from the Live Transcription Helper, `IZoomVideoSDKLiveTranscriptionHelper`, and `canStartLiveTranscription()` gives you a `bool`:

```cpp
IZoomVideoSDKLiveTranscriptionHelper* trans = video_sdk_obj->getLiveTranscriptionHelper();

bool canStart = trans->canStartLiveTranscription();
if (canStart) {
    trans->startLiveTranscription();
}

trans->stopLiveTranscription();
```

Call `startLiveTranscription()` when the check is true, and `stopLiveTranscription()` to end it. The transcribed text is delivered through a callback, so implement `onLiveTranscriptionMsgInfoReceived()` in your delegate, the object that receives SDK events, to get the transcription messages.